An IT administrator named Fatima already routes her engineers' terminal sessions through a Claude apps gateway, the self-hosted service that sits between Claude Code clients and the company's model provider. Now the product managers want Claude Desktop, and she would like its traffic to take the same path.

Claude Desktop connects to the same gateway through a different MDM key than the CLI uses. The setup has two halves. First, Fatima sets `bootstrapUrl` in Claude Desktop's managed configuration to the gateway's public URL followed by the bootstrap path:

```
<listen.public_url>/user/bootstrap
```

Second, she opts each user's gateway policy in with a `desktop` key. The gateway server must run Claude Code v2.1.203 or later. Once the connection is made, Claude Desktop sends model requests from every enabled tab through the gateway.